A jewelry seller wants customers to see fine detail during live product showings in the browser, so her developer plans to switch on high definition for every session. He is unsure whether to do so unconditionally.

The Zoom plugin's video-sdk/web skill, found in Anthropic's knowledge-work-plugins repository, advises checking HD capability before enabling it in the Zoom Video SDK for Web. The media stream's `isSupportHDVideo()` method reports whether 720p is supported. The app starts video with the `hd: true` option only when that check passes. The stream comes from `client.getMediaStream()`, which works only after the session has been joined.

```javascript
const stream = client.getMediaStream();

// Check if 720p is supported
const hdSupported = stream.isSupportHDVideo();

if (hdSupported) {
  await stream.startVideo({ hd: true });
}
```